Finished docs, sheets and decks come back for review in an Anthropic research preview that users address by typing or speaking in an app. No prompts or setup are involved, and Anthropic compares it to messaging "a teammate you trust". A single thread holds the whole history, and earlier messages are remembered. The product is Claude Duet, which runs on Opus 5.5.